Five rate limit windows can be named in a Python Agent SDK rate limit update: `"five_hour"`, `"seven_day"`, `"seven_day_opus"`, `"seven_day_sonnet"` and `"overage"`. To learn which of them applies, take the `RateLimitInfo` object from a `RateLimitEvent` message and read its `rate_limit_type` field. Code should allow for `None`, since the field is optional.

```python
def window_name(info: RateLimitInfo) -> str:
    if info.rate_limit_type is None:
        return "no window reported"
    return info.rate_limit_type
```